Law clinic students spend hours just locating a starting point for their research, according to the rationale written into Anthropic's legal-clinic plugin. Working out what to research, which statute is the right one and how the framework fits together is described there as often taking the most time while teaching the least. The plugin's answer is to hand students that starting point, unverified and without authority, as a set of leads that they must chase down themselves. The skill that does so is called `research-start`.